**Certificates**, on the page of a Claude Enterprise MCP tunnel, helps decide whether the list of expected certificate authorities (CAs) needs an extra entry. Consider each install that has ever connected to the tunnel. If one prints a CA fingerprint that an Owner doesn't find under **Certificates**, or prints nothing, add the old CA's fingerprint from your records to the list. The reason is that the proxy can use an old CA that the fingerprint command doesn't print.